**Representing a platform's customers in the Claude API**

Platforms built on the Claude API serve other parties: people who use the platform's product, or companies that buy Claude access which the platform resells. The API has a record type that stands for one such entity, covering both the end-user case and the resold-to company case. That record is the user profile, represented as a `UserProfile` object, and its details can be changed through `POST /v1/user_profiles/{user_profile_id}`.